Once adopted, minutes become the official record of board action and carry legal consequences, which is why a licensed attorney reviews them, edits them and takes professional responsibility first. A final note on the draft states this, identifies the document as a draft for attorney review, and warns against adopting it unreviewed. The note is removed before adoption. Claude is directed to add it by the board-minutes skill, part of Anthropic's corporate-legal plugin in anthropics/claude-for-legal.